Release day: Amara asks Claude, in a Claude Code cloud session, to push a version tag and delete three merged branches. Both actions are refused, although ordinary branch pushes worked all morning. She concludes that `main` is probably shielded from pushes too.

The refusals come from the GitHub proxy, which carries all GitHub operations in Anthropic-hosted cloud environments. It rejects branch deletions, and it rejects pushes of anything other than a branch, such as a tag.

Her conclusion about `main` is wrong, though. The proxy doesn't limit which branches a push can update. To control that, Amara has to configure it on GitHub itself, with branch protection rules or rulesets for the branches she wants guarded.